**`sandbox.workspace.size`**

`sandbox.workspace.size` is a setting in the sandbox values file of self-hosted Claude Managed Agents on Kubernetes. When file copying for the preview Files API is turned on, the value has to be high enough to hold three things: the files attached to a session, the outputs that the agent writes, and the session's working directory. Set it in each environment's values file alongside `sandbox.files.enabled`, and upgrade the sandbox chart afterward.